The Setup wizard and the Readiness page are two parts of the organization admin portal in Claude for Government. The Setup wizard is used to finish setting up a new organization. Readiness shows what is blocking users from using Claude, and for each blocking item it indicates where that item is resolved.